Typed requests, typed responses and async calls are what a Rust program gets when it talks to Claude through Anthropic's library. A request is a Rust value built with methods, the response arrives as a Rust value too, and the program awaits the call. The library that provides this access to the Claude API from Rust applications is the Anthropic Rust SDK, which is currently a beta release whose minor versions before 1.0 may break existing code.